**My band row is small, so it can't be a size problem, can it? It still isn't showing in Claude Code next to the other mods.**

It can be. Each mod gets its own row in the band above the prompt, but the rows don't get separate budgets: together they share the limits of a single tree. A modest row of yours can go missing because the combined rows exceed a limit.

To confirm, start Claude Code with `claude --debug` to write a debug log, then search it for `past the limits of the band`. If that phrase is there, draw a smaller tree from your mod, or ask the authors of the other mods to shrink theirs.